**I assumed the DataHub MCP server only searches database tables. Is that right?**

No, its search is wider than that. DataHub's MCP server, listed as a plugin in the Claude marketplace, lets AI agents search across datasets, dashboards and pipelines. After finding something, an agent can pull its ownership, governance policies, quality signals and documentation to understand what it is looking at. An agent that locates a dashboard, for instance, can go on to retrieve who owns it and what documentation exists for it.